Cost per attempt in Anthropic's output-cap benchmark, a set of about 130 internal repository tasks run with a plain API agent loop, rose with the cap on tokens per turn. Claude Opus 5.5 cost $3 USD per attempt at a 16,384-token cap and $4 USD at 64,000, priced at list prices. Claude Fable 5.1 cost $8 USD and $13 USD at the same two caps, priced as a customer is billed with a 5-minute prompt cache. The two models were therefore priced by different methods.